Who fetches the access token when a Claude Managed Agents agent calls an MCP server as itself? Anthropic does. It signs a short-lived JSON Web Token that names the agent and your organization, trades that JWT at the server's authorization server for an access token, and then makes the MCP call with the token it received. Your share of the work happens one time: put a `wag` credential in a vault and register the issuer URL from the response. The mechanism is the workload authorization grant (WAG), in beta on the Claude API by request.